**Where's the email in `attested_by`? Compliance API, Security posture endpoint.**

It isn't there. The object identifies the person by user ID alone: it has `type`, which is always `user_actor`, and `user_id`, which starts with `user_`. No name or email address comes with it.

To turn the ID into a person, call the List organization users endpoint, which gives the name and email address of each current member. Someone who has left the organization is not a current member, so that lookup won't cover them.

The ID is also useful for joining records. The `user_id` in `attested_by` matches the `user_id` of the `actor` on the attestation activity, so you can connect a control's attestation to that activity.